**`fallbacks` is rejected on Microsoft Foundry**

The `fallbacks` parameter, which enables the server-side fallback beta for retrying refused requests on another model, doesn't work on Microsoft Foundry. A Claude request there that includes it receives a 400 `invalid_request_error`:

```text
The `fallbacks` parameter is not supported for Azure AI Foundry requests.
```

"Azure AI Foundry" in this text is another name for Microsoft Foundry, so the message does refer to the platform that received the request. Server-side fallback is available in beta on the Claude API and on Claude Models on Google Cloud (Anthropic managed).